If a server rejects incoming Zoom webhooks because their signatures do not verify, there are two causes to consider: the secret is wrong, or the payload was modified. The recommended check is to confirm that WEBHOOK_SECRET has the same value as the one in the app configuration. This diagnosis is the entry for "Invalid webhook signature" in the error table of "Meeting Details with Event Subscription", a use-case guide shipped in the partner-built Zoom plugin for Claude.